Ferry bookings arrive by fax at an island operator, and an agent types them into a desktop reservation program. The team calls Claude through Amazon Bedrock's InvokeModel API (`bedrock-runtime`) and hopes to try Claude Haiku 5.5 while keeping its `computer_20251124` handlers. Where does the beta flag go?

On Amazon Bedrock, this earlier beta version of the computer use tool, which gives Claude desktop control, is also accepted by Claude Haiku 5.5, Claude Sonnet 5.5, Claude Opus 5.5, Claude Fable 5.2 and Claude Mythos 5.2, provided the request carries `computer-use-2025-11-24`. With InvokeModel, that value is not sent as a header. It belongs in the `anthropic_beta` array of the request body, next to the other fields:

```json
{
  "anthropic_beta": ["computer-use-2025-11-24"]
}
```

The extra model support is specific to Bedrock; Claude Opus 5.5 on the Claude API accepts only `computer_toolset_20260801`.